**Deciding where links open in a Zoom Virtual Agent iOS app**

A link that comes up in a Zoom Virtual Agent campaign on iOS can stay in-app, open in `SFSafariViewController`, or go to the system browser. The app, which loads the campaign URL in a `WKWebView`, makes that routing choice in its navigation delegates. Those three destinations and the use of navigation delegates are prescribed by the integration model of `virtual-agent/ios`, a skill in the partner-built Zoom plugin for Claude in Anthropic's knowledge-work-plugins GitHub repository.